When several primary endpoints raise the same analytic issues, a protocol may describe their statistical approach together as a group. The items to cover for each primary endpoint include a definition of what is measured or observed, its calculation where that is not readily apparent, its scale (nominal/binary/categorical, ordinal, interval), and a statement of whether it is a single endpoint/summary measure or a repeated one. FDA-Clinical-Protocol-Template.md, from Anthropic's clinical-trial-protocol skill in anthropics/healthcare, sets this out in Section 9.4.2.